**429 `schema_compilation_rate_limit_exceeded` on a schema that worked earlier**

*We generate a different JSON output schema per job for Claude structured outputs. Now even our old standard schema fails with a 429 `rate_limit_error` and code `schema_compilation_rate_limit_exceeded`. Why that one?*

The limit belongs to your organization, not to an individual schema. The Claude API compiles a JSON output schema before Claude runs, and this error means your organization has used up its share of compile time. Sending many different schemas, as you do, is one way to get there. Once the share is spent, a schema that was compiled before can receive the error too.

Retry later, or send fewer different schemas. On Claude Models on Google Cloud (Google managed) and Amazon Bedrock, this same situation returns a 529 error instead.